At three in the afternoon, a freelance web developer on a subscription plan finds that Claude Code has stopped accepting her requests in the middle of a client's checkout page. She wonders whether something broke.

Nothing did. Subscription plans include a rolling usage allowance, and when it runs out Claude Code shows one of these messages:

```text
You've hit your session limit · resets 3:45pm
You've hit your weekly limit · resets Mon 12:00am
You've hit your Opus limit · resets 3:45pm
You've hit your Sonnet limit · resets 3:45pm
```

The first part tells her which limit she reached, and the part after the dot tells her when it resets. Claude Code blocks further requests until that time. With the session message above, she can resume at 3:45pm, while the weekly message would mean waiting until Monday at 12:00am.